**What permissions sit behind the "Test setup" button for a customer-held EFS bucket, and are they used only once?**

Both "Test setup" and later checks use the role `anthropic-efs-${RoleDigest}-verify`, so it stays in use after the first test. In the Enterprise Frontier Safeguards (EFS) template for Amazon S3, its test objects are handled through this statement:

```yaml
- Sid: ProbeUnderVerifyPrefix
  Effect: Allow
  Action: ["s3:PutObject", "s3:GetObject", "s3:GetObjectVersion", "s3:DeleteObject", "s3:DeleteObjectVersion"]
  Resource:
    - Fn::Sub: "${RetentionBucket.Arn}/verify/*"
    - Fn::Sub: "${RetentionBucket.Arn}/safeguards-data/verify/*"
```

Those five actions let the verifier write, read and fully delete a small test object, and this statement allows them in those two folders alone. The verify role also reads the bucket configuration, including versioning, lifecycle, encryption and the bucket policy.